**Question:** Inherited a Claude integration that references `skills-2025-10-02`. No comments anywhere. What feature is that, and does it depend on anything else?

**Answer:** That string names the Agent Skills beta, which Anthropic launched on October 16, 2025 as a new way to extend Claude's capabilities. A Skill is an organized folder of instructions, scripts and resources that Claude loads dynamically to carry out a specialized task. The initial release had two kinds: prebuilt Skills managed by Anthropic, and custom Skills that developers uploaded themselves. There was one dependency that applied to every Skill: the code execution tool had to be enabled. When you trace the inherited code, check that it turns on code execution wherever it uses a Skill.